A museum archive team wants an agent to read 400 scanned-and-transcribed letters and note the people and places in each. Their draft design has the lead agent spawning one helper per letter.

A dynamic workflow run in Claude Managed Agents (beta) suits this better. A run handles work with many pieces better than a roster, the list of agents that a coordinator delegates to, and a multiagent session allows at most 25 child threads. Workflow runs fit work such as reviewing hundreds of documents, cross-checking many sources, or repeating the same step across many items. The letters match the first and third cases.

Workflows are on by default when the coordinator's `multiagent` field has type `multiagent_20261001`. The team keeps them on, adds a `system` prompt line such as "For a large batch of letters, start a workflow run," and gives the session a budget.